`route_to_destination_id` is an optional string-or-null field of the `ccr_agent_proxy_rule_created` activity, listed by the Claude Compliance API at `GET /v1/compliance/activities`. An agent proxy rule decides what happens to a session's matching outbound requests, and this field names the configured destination to which the rule sends allowed requests instead of the host they name. Values look like "apd_01HX...". When the rule reroutes nothing, the field is unset.